# Code review: building query parameters for Get chat messages

A Python helper prepares the next request to the Claude Compliance API endpoint `GET /v1/compliance/apps/chats/{claude_chat_id}/messages`. The goal is to read messages created from the start of November 2026 onward, one page at a time.

```python
def next_params(previous):
    return {
        "limit": 5000,
        "after_id": previous["first_id"].split("_")[-1],
        "created_at": {"gt": "2026-11-01"},
    }
```

**The limit is out of range.** `limit` has a minimum of 1 and a maximum of 1000. Deleting it would not give a default page size either: with no `limit`, the whole result set arrives in one response.

**The cursor is the wrong field.** The next page is requested by passing the latest response's `last_id` as `after_id`. The value `first_id` belongs with `before_id`, which fetches the previous page.

**The cursor is being parsed.** The `split` call assumes an internal structure. These cursors are opaque strings whose format may change without notice, so they go back untouched.

**The time filter has two faults.** Its values must be RFC 3339 date-times, not bare dates. Also, `gt` means strictly after, which would exclude a message created exactly at the boundary, whereas `gte` means at or after. The upper bounds are `lt` (before) and `lte` (at or before). The `updated_at` object accepts the same four keys.

```python
def next_params(previous):
    return {
        "limit": 1000,
        "after_id": previous["last_id"],
        "created_at": {"gte": "2026-11-01T00:00:00Z"},
    }
```

One more point matters when reading the returned timestamps. A human message's `created_at` is its send time, but an assistant message's `created_at` is when the assistant completed its final content block.